A site reliability engineer named Tomas has an access key, a secret key and a session token in his terminal. He wants to smoke-test an agent with nothing but curl and is about to write his own script for computing request signatures.

He can skip the script. The curl example for Create Session in Managed Agents on Amazon Bedrock (beta) authenticates with AWS SigV4 signing, passed as three options:

```bash
--aws-sigv4 "aws:amz:$AWS_REGION:bedrock" \
--user "$AWS_ACCESS_KEY_ID:$AWS_SECRET_ACCESS_KEY" \
-H "x-amz-security-token: $AWS_SESSION_TOKEN"
```

The `--aws-sigv4` value holds the Region and ends in `bedrock`. The `--user` value joins the access key ID and the secret access key with a colon. The session token travels in the `x-amz-security-token` header. Tomas adds these options to a `POST` to `https://bedrock.$AWS_REGION.amazonaws.com/anthropic/v1/sessions`, together with `Content-Type: application/json`, `anthropic-version: 2026-10-21` and `anthropic-beta: managed-agents-2026-04-01`.